**The `why` attribute of `desktop_local_policy_check_failed`**

`why` is an attribute of Claude Desktop's `desktop_local_policy_check_failed` collector event, and it requires Claude Desktop 19.28495.1 or later. It holds one word for the first kind of policy limit that is missing from the device's Claude Code managed settings. Examples are `sent_sandbox` for the sandbox settings and `sent_rules` for permission rules. The value is `settings_unanswered` if Claude Code didn't say which settings it applies.